**`invalid_grant`: stop first, diagnose second**

`invalid_grant` tells a Linked billing app (Claude Platform OAuth, beta) that a customer's refresh token can't be used now, without saying why. Stop refreshing that customer. Then check two things before linking anyone again. The customer's organization may be suspended: ask Anthropic support or your account team, don't unlink, and keep the refresh token, because it works again when the suspension ends. Or the cause may be yours, such as an archived workspace, which is worth looking for when all customers got the error at once.